**Comparison: `pause_turn` and `tool_use` when Claude API server tools are involved**

Two stop reasons can leave a server tool turn unfinished on the Claude API, and they call for different follow-up requests. Server tools are run by Anthropic; client tools are run by your code.

| | `pause_turn` | `tool_use` in a mixed turn |
|---|---|---|
| Cause | The API paused its server-side agentic loop on a long-running turn | Claude called a server tool and a client tool in one group of parallel calls |
| Your work | Return the paused response as-is | Run the client tools |
| Added to `messages` | The paused assistant content | The assistant response, then a user message of `tool_result` blocks |

**After `pause_turn`.** A continuation may itself pause. Inspect `stop_reason` every time, continue until another value appears, and cap the attempts. Requests that enable Resumable Messages, a beta feature, continue with the response's resumption token. With that feature enabled and no token supplied, the continuation can return a 400 error.

**After a mixed turn.** Take `web_fetch` called alongside a user-defined tool. The API holds the fetch back and returns at once so that your tool runs first. The `content` has a `server_tool_use` block and a `tool_use` block, with no result block for the fetch. Your user message consists solely of `tool_result` blocks, one per `tool_use` block:

```json
{
  "role": "user",
  "content": [
    {
      "type": "tool_result",
      "tool_use_id": "toolu_01PjgRJLbXrXEMZwDNYLnBqk",
      "content": "Linux demo-host 6.8.0-52-generic x86_64 GNU/Linux"
    }
  ]
}
```

Leave the `tools` array unchanged. If the waiting server tool is no longer defined, the request fails with a 400 whose message ends ``but no `web_fetch` tool was provided``.